# How to Run a Sequencing Pipeline with the Bio-Research Plugin

These steps use Anthropic's Bio-Research plugin, from the anthropics/knowledge-work-plugins repository, to analyze sequencing data with its Nextflow Pipelines skill.

**Step 1. Install the plugin and list its tools.** The first command installs it, and `/start` shows which tools are available.

```bash
# Install the plugin
/install anthropics/knowledge-work-plugins bio-research

# Run the start command to see available tools
/start
```

**Step 2. Decide whether you want the optional servers.** Two MCP servers need a separate binary download from their GitHub releases pages. One is 10X Genomics txg-mcp, which fills the `~~genomics platform` category with cloud analysis data and workflows. The other is ToolUniverse, from Harvard MIMS, which fills the `~~tool database` category with AI tools for scientific discovery.

**Step 3. Get the data.** The Nextflow Pipelines skill runs nf-core bioinformatics pipelines on local sequencing data or on public data from GEO/SRA. The plugin's sequencing workflow begins by downloading public data from GEO/SRA.

**Step 4. Pick the pipeline that matches the question.**

- Use rnaseq to measure gene expression and differential expression.
- Use sarek to call germline and somatic variants in WGS/WES data (whole-genome or whole-exome sequencing).
- Use atacseq to analyze chromatin accessibility.

**Step 5. Verify the outputs.** The workflow ends with this check after the RNA-seq, variant calling or ATAC-seq pipeline has run.

Single-cell RNA sequencing (scRNA-seq) data has its own workflow in the plugin. There, quality control comes first, and the scvi-tools skill then handles integration, batch correction and cell type annotation.